# Decision guide: which URL lists my deployment runs?

List Deployment Runs is a beta Managed Agents endpoint that returns the records a deployment produces when it fires. The path always ends in `/v1/deployment_runs` and the method is GET, but the part in front of that path, and the place where a workspace is named, depend on the platform that you use.

**You call the Claude API directly.** Send the GET request to `https://api.anthropic.com/v1/deployment_runs`. A basic listing needs neither query parameters nor a body.

**You use Claude Platform on AWS.** Replace `api.anthropic.com` with a host that contains your region: `https://aws-external-anthropic.$AWS_REGION.api.aws/v1/deployment_runs`. The workspace is not part of this URL. It goes in a header, `anthropic-workspace-id: $ANTHROPIC_AWS_WORKSPACE_ID`.

**You use Google Cloud (Anthropic managed).** Both the project and the workspace ID sit inside the path:

```
https://claude.googleapis.com/v1/projects/$ANTHROPIC_GOOGLE_CLOUD_PROJECT/locations/global/workspaces/$ANTHROPIC_GOOGLE_CLOUD_WORKSPACE_ID/invoke/v1/deployment_runs
```

The credential is a Google access token presented as a bearer token, which curl can obtain inline with `-H "Authorization: Bearer $(gcloud auth application-default print-access-token)"`.

| Platform | Host | Where the call names the workspace | Credential |
|---|---|---|---|
| Claude API | `api.anthropic.com` | Not named in the basic call | API key as bearer token |
| Claude Platform on AWS | `aws-external-anthropic.$AWS_REGION.api.aws` | `anthropic-workspace-id` header | AWS SigV4 signing |
| Google Cloud (Anthropic managed) | `claude.googleapis.com` | URL path | Google access token as bearer token |

A script that supports several platforms therefore switches the base URL, the credential and the placement of the workspace ID together.